# Comparison: a web session, Projects and Claude Tag in Claude Code

Three Claude Code offerings answer three different questions about scale: how long the work runs, how many sessions it takes, and who shares access to Claude.

**One long task: Claude Code on the web.** A cloud session is a Claude Code session that runs in the cloud, Anthropic-managed by default. You start one from your browser at claude.ai/code, and disconnecting does not stop it. Pick this for a long-running task that needs little steering, or for work that should go on while you are offline.

**A larger body of work: Projects.** Some efforts take many cloud sessions. With Projects, you talk to Claude in one conversation, and Claude coordinates the sessions for that body of work and reports back. The difference from a single web session is the coordinating role that Claude takes across sessions.

**A whole organization: Claude Tag.** This integration concerns identity and access. It runs `@Claude` as the shared identity of your organization, with access that an admin configures, and it is meant for shared team access. Claude Tag is available on Team and Enterprise plans.

Three short cases show the split. A developer who wants one refactor to continue after closing the browser opens a session at claude.ai/code. A developer whose effort spans many sessions, and who wants the results reported in one place, uses Projects. An Enterprise admin who wants colleagues to work with a common `@Claude` sets up Claude Tag.